# Reference: exporting the integration tracker (Mode 5)

In Anthropic's corporate-legal plugin, part of the claude-for-legal repository, the integration-management skill tracks the legal side of post-closing M&A integration. Its fifth mode, Export, turns the tracker into a flat CSV file or a markdown table.

```
/corporate-legal:integration-management --export [--format csv|table] [--section all|consents|contracts|workplan]
```

With no options given, the export covers all sections and comes out as CSV. The `--format` option chooses between `csv` and `table`, and `--section` can narrow the output to consents, contracts or the workplan.

## CSV layout

Each item occupies one row, and a column named `section` records which part of the tracker the row belongs to. The remaining columns depend on the section. In the names below, `pa` stands for purchase agreement.

| Section | Columns |
|---|---|
| Workplan | id, phase, description, owner, workstream, priority, deadline, status, blocker |
| Consents | id, counterparty, contract_type, required_consent, pa_deadline, status, assigned_to, obtained_date, notes |
| Contracts | id, name, counterparty, contract_type, annual_value, assignment_mechanism, tier, required_consent, pa_deadline, status, assigned_to, notes |

The consents and contracts lists overlap heavily. Only consents rows carry `obtained_date`, while only contracts rows carry `name`, `annual_value`, `assignment_mechanism` and `tier`. Workplan rows share just `id` and `status` with the other two.

## Intended audience

The skill describes the export as its shareable format, and names three uses as suitable: outside counsel, corporate development, or a board integration update.